**I expected Claude's reply in Java to be one string I could print. How do I get the text out of the `Message` object?**

A `Message` from the Anthropic Java SDK holds its content as content blocks, not as a single string. Loop over the blocks from `content()`, and for each one check whether a text block is present before printing it:

```java
message.content().forEach(contentBlock ->
    contentBlock.text().ifPresent(textBlock -> IO.println(textBlock.text())));
```

`text()` shows up twice with different jobs. On the content block it gives you the text block if there is one, which is why `ifPresent` follows. On the text block it gives the text to print. `IO.println` is the JDK 25 style, so use `System.out.println` on earlier JDKs.